**Worked example: two uses of `Events.Send` in one Claude Managed Agents turn (Go)**

A Go command-line program asks a Managed Agents session to review some code, and one tool call pauses for approval along the way. The program uses the beta call `client.Beta.Sessions.Events.Send` twice, each time with a different variant of `anthropic.BetaManagedAgentsEventParamsUnion`. A small helper makes the shared shape visible:

```go
send := func(e anthropic.BetaManagedAgentsEventParamsUnion) {
    if _, err := client.Beta.Sessions.Events.Send(ctx, session.ID, anthropic.BetaSessionEventSendParams{
        Events: []anthropic.BetaManagedAgentsEventParamsUnion{e},
    }); err != nil {
        panic(err)
    }
}
```

The first send is the request. It happens after `StreamEvents` has opened the event stream, since that stream carries nothing from before its opening.

```go
send(anthropic.BetaManagedAgentsEventParamsUnion{
    OfUserMessage: &anthropic.BetaManagedAgentsUserMessageEventParams{
        Content: []anthropic.BetaManagedAgentsUserMessageEventParamsContentUnion{{
            OfText: &anthropic.BetaManagedAgentsTextBlockParam{Text: "Review the auth module"},
        }},
    },
})
```

Later, an event `current` from `stream.Current()` has a permission that evaluated to `ask`. The program calls `approve`, a function of its own with the signature `approve(e anthropic.BetaManagedAgentsStreamSessionEventsUnion) bool`. Here it prompts the person at the terminal; an unattended run would deny.

```go
result := anthropic.BetaManagedAgentsUserToolConfirmationEventParamsResultDeny
if approve(current) {
    result = anthropic.BetaManagedAgentsUserToolConfirmationEventParamsResultAllow
}
send(anthropic.BetaManagedAgentsEventParamsUnion{
    OfUserToolConfirmation: &anthropic.BetaManagedAgentsUserToolConfirmationEventParams{
        ToolUseID: current.ID,
        Result:    result,
    },
})
```

This second send names the paused call by the streamed event's ID and grants permission only if the person agreed.